Whether open source code may be used commercially is a call that engineering and legal make jointly, and Anthropic's claude-for-legal IP Counsel Plugin does not make it for them. What the plugin contributes is a list of the obligations that licenses impose and the places where licenses are incompatible, without approving the use. That review is the job of the `/ip-legal:oss-review` skill.